`modelOverrides` pairs with `availableModels` when Claude Code combines managed settings sources under `managedSourcesBehavior: "merge"` (v2.1.242 or later). Normally Claude Code takes `modelOverrides` from the highest source that sets it. The exception arises when a higher source sets `availableModels` without `modelOverrides`: in that case Claude Code ignores `modelOverrides` from every source.